To get agent logs into the same place as everything else, an engineer at a car-rental company wrote a small helper that tails the container's output and posts each line to the company's OpenTelemetry collector. The helper crashes often and drops lines.

The self-hosted Claude Managed Agents server can deliver its log lines to the collector itself. Set one environment variable for the server:

```bash
OTEL_LOGS_EXPORTER=otlp
```

With `OTEL_LOGS_EXPORTER` set to `otlp`, the server sends its log lines to your OpenTelemetry collector while still writing them to standard error, so whatever Docker, Kubernetes, or a service manager collects continues to arrive.

Those log lines can identify people, which is worth knowing before pointing them at a collector that many colleagues read. The server keeps no log files, so the log pipeline and collector determine how long the lines are kept.